Elena writes grant proposals and wants to hand her agent a task, a description of what finished looks like, and a cap on retries, all at once. The launch-your-agent skill's default kickoff for a Claude Managed Agents session (one run) does this with a `user.define_outcome` event, sent to `POST /v1/sessions/$SESSION_ID/events`. It combines the task (`description`), the definition of done (`rubric`) and a retry budget (`max_iterations`, default 3, maximum 20), and the agent starts immediately.

```bash
ant beta:sessions:events send --session-id "$SESSION_ID" <<YAML
events:
  - type: user.define_outcome
    description: <task>
    rubric: {type: text, content: "<rubric markdown>"}
    max_iterations: 3
YAML
```

If her rubric lives in a document, she can upload it first through the Files API (`POST /v1/files`, which is out of beta and needs no extra beta header) and pass `"rubric":{"type":"file","file_id":"file_..."}` in place of the text form.